Anthropic Sandbox Runtime is distributed as the npm package `@anthropic-ai/sandbox-runtime` and works both as a command-line tool and as a library. A global install looks like this:

```bash
npm install -g @anthropic-ai/sandbox-runtime
```

On the command line, the command to be sandboxed is passed to `srt`, which runs it under the sandbox's filesystem and network restrictions:

```bash
srt "curl anthropic.com"
srt "cat README.md"
```